**Q: Before URL-based client IDs were proposed, how did MCP clients register?**

When SEP-991 was created on 2025-07-07, it described two client registration approaches that the Model Context Protocol (MCP) supported. The first was pre-registration, in which client developers or users manually registered the client with each server. The second was Dynamic Client Registration (DCR), a just-in-time method in which the client sent its metadata to a register endpoint on the authorization server. SEP-991 proposed Client ID Metadata Documents, where the client ID is an HTTPS URL pointing to JSON metadata, as an addition to those two. That description dates from the proposal, which is a historical record, and the current MCP specification holds the authoritative requirements.